Three nested levels appear in an OpenTelemetry trace once an application and the Claude API are linked: the application's span on the outside, the Anthropic SDK's span within it, and innermost the API span. Getting that shape requires calling the SDK while one of the application's own spans is open. With the Anthropic Go SDK, that means handing the context returned by `otel.Tracer("my-service").Start` to the SDK call.